# Replies from a platform team's help queue

These tickets concern Claude Messages API requests that use async tools: requests with the wait tool, a running result (`status: "running"`), or a late result (one that follows an earlier result of the same call).

**Ticket: "Can the wait tool be renamed so it stops colliding with our `wait` tool?"**

No. Its name is always `wait`, and listing it next to a custom tool of that name returns the 400 error `Tool names must be unique`, as any two tools in `tools` with one name do. Rename your custom tool, for example to `hold_order`. Make the change in `tools` and also in that tool's earlier calls in `messages`.

**Ticket: "Our main model supports async tools, yet we get `uses async tools, which that model does not support`."**

That message is about `fallbacks`. Every model in the list has to support async tools, so a single one without support fails the request. Replace each such model with one that has support, or delete it. If the list would end up empty, omit the `fallbacks` field altogether.

**Ticket: "Code that Claude wrote calls our inventory sync, which takes 20 minutes. What do we send back?"**

This is programmatic tool calling, where the code waits about 4 minutes for a result and the call can't be async. Don't send a running result. Within those minutes, send one final result whose text says that the sync continues. Claude can get the output from a later tool call, for instance to a tool that reports the sync's status. For a job that finishes inside the window, send one final result when it is done.